**Avoiding Git LFS downloads when fetching a plugin marketplace**

Cloning or updating a plugin marketplace that lives in a Git repository can involve Git LFS downloads. Claude Code gained a way to leave those downloads out in release 2.1.153. It works for marketplace sources of the `github` type and of the `git` type, during the clone as well as during updates. The option that does this is named `skipLfs`.